**Q: I keep guessing at argument names (`environment`? `env_id`?) when starting a Claude Managed Agents session with a file attached. Could someone show a full PHP call?**

The environment argument is `environmentID`. A session with a mounted file can be created with these four named arguments:

```php
use Anthropic\Beta\Sessions\BetaManagedAgentsFileResourceParams;

$session = $client->beta->sessions->create(
    agent: $agent->id,
    environmentID: $environment->id,
    asyncTools: ['type' => 'enabled'],
    resources: [
        BetaManagedAgentsFileResourceParams::with(fileID: $file->id, mountPath: '/data.csv'),
    ],
);
```

`agent` takes the ID of an agent that already exists; create it once during setup and store the ID instead of creating one per request. `environmentID` takes the environment's ID, `asyncTools` is set to `['type' => 'enabled']`, and `resources` is an array of mounts that point at uploaded files. Use PHP SDK 1.0.0 or later, since older versions require `type:` on most `::with()` calls.